# Configuration review: broker settings for a gateway and an MCP server

An administrator wants Claude Desktop on 3P to use the OS identity broker, the operating system's native Microsoft Entra ID sign-in component, for LLM gateway single sign-on and for one managed MCP server. The fragments show only the keys under review.

Gateway:

```json
{
  "inferenceFoundryAuthFlow": "broker",
  "inferenceGatewayOidc": { "issuer": "https://idp.example.com" }
}
```

MCP server entry:

```json
{ "oauth": { "authFlow": "broker" } }
```

**Comment 1: wrong key.** `inferenceFoundryAuthFlow` controls the Microsoft Foundry provider. The gateway's key is `inferenceGatewayOidcAuthFlow`. The remaining two are `inferenceIdpAuthFlow` for Amazon Bedrock identity provider sign-in (through a proxy) and `inferenceVertexWorkforceAuthFlow` for Workforce Identity on Google Cloud's Agent Platform.

**Comment 2: the issuer is not Entra ID.** The gateway flow can use the broker only with Entra ID as identity provider, so `issuer` must have the form `https://login.microsoftonline.com/TENANT_ID/v2.0`. The same rule governs `inferenceIdpOidc` and `inferenceVertexWorkforceOidc`.

**Comment 3: the `oauth` object is incomplete.** A brokered managed MCP server also requires `tenantId`, `clientId` and `scope`.

Corrected fragments, with placeholders in capitals:

```json
{
  "inferenceGatewayOidcAuthFlow": "broker",
  "inferenceGatewayOidc": {
    "issuer": "https://login.microsoftonline.com/TENANT_ID/v2.0"
  }
}
```

```json
{
  "oauth": {
    "authFlow": "broker",
    "tenantId": "TENANT_ID",
    "clientId": "CLIENT_ID",
    "scope": "SCOPE"
  }
}
```

**Comment 4: check Entra ID too.** Broker token requests include no client secret, so each app registration that these features sign in against needs **Allow public client flows** set to **Yes**, besides its API permissions. The control is under **Authentication**, on the **Settings** tab in **Web and SPA settings** (**Advanced settings** on older portal versions).